**Update Agent on Claude Platform on AWS: complete call**

Update Agent edits a Managed Agents agent (beta). On Claude Platform on AWS, the full curl command combines a regional host, SigV4 signing, a session token and a workspace header:

```bash
curl https://aws-external-anthropic.$AWS_REGION.api.aws/v1/agents/$AGENT_ID \
    -H 'Content-Type: application/json' \
    -H 'anthropic-version: 2026-10-21' \
    -H 'anthropic-beta: managed-agents-2026-04-01' \
    --aws-sigv4 "aws:amz:$AWS_REGION:aws-external-anthropic" \
    --user "$AWS_ACCESS_KEY_ID:$AWS_SECRET_ACCESS_KEY" \
    -H "x-amz-security-token: $AWS_SESSION_TOKEN" \
    -H "anthropic-workspace-id: $ANTHROPIC_AWS_WORKSPACE_ID" \
    -d '{"description": "updated", "version": 1}'
```

It fails if the agent's current version is not 1.